**My `package.json` has `@anthropic-ai/sdk` and no telemetry. What's missing for spans?**

*A colleague sent me two OpenTelemetry package names from memory and said that should do it.*

The list has four entries. A TypeScript application that traces the Anthropic SDK and doesn't use the OpenTelemetry SDK yet installs `@opentelemetry/api`, `@opentelemetry/sdk-trace`, `@opentelemetry/context-async-hooks` and `@opentelemetry/core`. One command covers them:

```bash
npm install @opentelemetry/api @opentelemetry/sdk-trace @opentelemetry/context-async-hooks @opentelemetry/core
```

That sets up the OpenTelemetry SDK with a console exporter, which you use to print spans. Upgrade the Anthropic TypeScript SDK as well with `npm install @anthropic-ai/sdk@latest`, since tracing setup begins from the latest version. Projects that already use the OpenTelemetry SDK need only that upgrade at the install stage.